**"Anthropic could not assume the verify role" with fixed role names**

This **Test setup** message in the Claude Console concerns Amazon S3 customer-owned storage for Enterprise Frontier Safeguards (EFS, in beta). If the bucket has never passed and its IAM roles have fixed names, such as `anthropic-efs-ingest`, an earlier setup file created it. Anthropic doesn't accept such a new bucket, and changing the roles doesn't help.

1. Delete the storage destination.
2. Restart **Connect storage** with a new bucket name and the dialog's file or values. With Terraform, use a new folder; don't apply in the earlier one.
3. Optionally remove the earlier roles if no other bucket uses them, then delete the unused bucket.